MCP tunnels are the tool for two situations. In the first, Claude needs a Model Context Protocol (MCP) server that can't have a public endpoint. In the second, you can't allow inbound traffic from Anthropic's IP addresses. A tunnel handles these by giving Claude a path to the server over connections that start inside your network. When the server is already reachable from the internet, skip the tunnel and connect directly. Tunnels are available in Claude Enterprise and are a research preview on Claude Platform.